Olu runs a small analytics group inside a logistics company. He wants his Slack channel's @Claude to have one extra capability his team built, while keeping all the abilities the company already provides. The config-guide skill of Anthropic's claude-tag-troubleshoot plugin describes exactly this behavior. Skills and plugins are both inherited as a union along the chain of agent scopes, which runs from a channel agent scope (an overlay for one channel) through a workspace agent scope to the org-level agent. Olu adds his team's skill to his channel's agent scope, and the channel ends up with that skill plus everything its parents supply. The same rule holds for plugins. The union has a limit: an agent scope can add skills or plugins, but it cannot remove any that a parent provides.